# How to page through an organization's Claude Tag Bundles with curl

These steps use List Bundles, a beta method of the Claude API that returns an organization's Claude Tag Bundles one page at a time.

**1. Make the first call.** Send the API key as a Bearer token:

```bash
curl https://api.anthropic.com/v1/organizations/claude_tag/bundles \
    -H 'anthropic-version: 2026-10-21' \
    -H 'anthropic-beta: experimental-claude-tag-2026-10-21' \
    -H "Authorization: Bearer $ANTHROPIC_API_KEY"
```

The `anthropic-version` header takes a string, and `anthropic-beta` takes an array of AnthropicBeta values. Both are listed as optional for this method. The values above, `2026-10-21` and `experimental-claude-tag-2026-10-21`, are the ones in the documented example.

**2. Choose a page size.** With no `limit` in the query string, the page size is 20. To change it, set `limit` to an integer between 1 and 100.

**3. Ask for the next page.** Copy the `next_page` value from the response into the optional `page` query parameter. The value is an opaque cursor, so pass it back exactly as received. Here it is stored in the shell variable `NEXT_PAGE`:

```bash
curl -G https://api.anthropic.com/v1/organizations/claude_tag/bundles \
    --data-urlencode "limit=50" \
    --data-urlencode "page=$NEXT_PAGE" \
    -H 'anthropic-version: 2026-10-21' \
    -H 'anthropic-beta: experimental-claude-tag-2026-10-21' \
    -H "Authorization: Bearer $ANTHROPIC_API_KEY"
```

**4. Stop at the end.** Repeat step 3 with each new cursor until a response has `next_page` set to null, which marks the last page.